**Two checks before restricting your own tools**

Because your application runs custom tools itself in Claude Managed Agents, a beta product, a denial only stops a call when your code respects it. First, confirm that the application acts on the outcome of every call. Otherwise it may execute a call that was refused or one that has not been approved yet. Second, move to the latest SDK version, since earlier tool runners and environment workers can execute denied calls too. With both done, add the custom tool's `permission_policy`.